# Troubleshooting: a streamed turn on a message thread in Go or Java

This entry applies to the SDK helper for message threads, a beta Messages API feature in which the server briefly stores a conversation so that each request sends only new messages. The helper ships in the Go SDK from v2.2.0 and in the Java SDK from 3.2.0.

**Setup.** A Go program creates the helper with `client.Beta.Messages.NewThread(anthropic.BetaMessageThreadCreateParams{...})` and submits each turn with `thread.Send(ctx, anthropic.BetaMessageThreadSendParams{...})`. A Java program builds it with `client.beta().messages().thread(ThreadCreateParams.builder()...build())` and submits turns with `thread.send("...")`. Both helpers can also stream a turn.

**Symptom 1: the stream dropped and the reply never finished.** The helper did not try again, and that is expected, because retrying a dropped stream is left to your code. To recover, call the helper's send method (`Send` in Go, `send` in Java) with no messages. An empty send tells the helper to re-send the turn that was interrupted.

**Symptom 2: the thread is not ready for the next turn after streaming.** Look for a code path that stops reading the stream early, such as a loop that exits once it finds the text it wanted, or a handler for a user who pressed a stop button. A streamed turn has to be finished in one of two ways: read the stream through to its end, or close it. Either action frees the thread for the following turn.

**Prevention.** Give every streaming path, including error and cancel paths, a step that drains or closes the stream, and add a handler for dropped streams that issues the send with no messages.